Roughly 90% of data-model pull requests carried a skill change in the same diff, Anthropic's data team reported on June 3, 2026. Two mechanisms lay behind that figure: skill markdown stored alongside the transformation models in one repo, and a review hook that flags reporting-model changes leaving skill files untouched. Maintenance also meant removal, since scaffolding written for old failure modes was pruned regularly as models got better. The practices are described in "How Anthropic enables self-service data analytics with Claude."